"An error moved from apply to plan" is one of two allowed cases in REVIEW.md of the Anthropic Terraform provider repository. It permits a new plan-time error, raised by a validator, `ValidateConfig` or `ModifyPlan`, when every plan it rejects is one whose apply already fails on the base branch, which review treats as released. The change has a cost: a `terraform plan` gate that passed now fails, and the error holds up the rest of the workspace until the configuration is fixed. REVIEW.md accepts that cost because the apply behind it never succeeded.